**Q: I'm new to the prospect-intake skill in Anthropic's Claude for Financial Advisors plugin, and I assumed the tables in its prospect summary would show share counts and a dollar value for every position. Is that what they hold?**

No, neither table has a column for quantities or values. In the prospect summary template, the Accounts in Scope table has three columns: the account type (the sample given is "Traditional IRA"), the custodian or provider, and the statement date. The Holdings Snapshot table has two, pairing an account label with the tickers or fund names held in that account. The header rows read:

```
| Account Type | Custodian/Provider | Statement Date |
| Account | Holdings |
```

The template's one dollar figure sits in a separate section, Total Assets Under Review.